Why does the agent start a new turn right after a dynamic workflow run ends, with no visible message prompting it? In Claude Managed Agents (beta), word of the run's end reaches the agent off the stream. Following `workflow_run.status_ended`, the server delivers a message that appears as an event nowhere, so don't expect an `agent.thread_message_received` from the run to mark it. The agent's turn is its response to this message, which is called the ending notice.